When Claude Code runs in an SSH session or in a cloud session, speaking a prompt instead of typing it is not possible. The reason is a hardware requirement: the speech feature records from a local microphone, and those two session types do not meet it. This limit belongs to Claude Code voice dictation, the feature that the `/voice` command switches on.